Drafts and other skill outputs from the Litigation Counsel Plugin (litigation-legal), in Anthropic's claude-for-legal repository, can contain statements of fact that have not yet been confirmed to source. Counsel must check such a statement before anyone depends on it. To show where that checking is needed, the plugin tags the assertion inline with the second of its three markers, which its README writes this way:

```
[VERIFY: specific fact]
```